**Q: Am I right that Square's Claude-based tools are meant to suggest actions while the seller stays in charge?**

That matches Square's description. In a testimonial in Anthropic's article "Building commerce agents with Claude," Square said it is building agentic tools that watch sales, labor and inventory and "come back with real next steps, not just an answer, while keeping sellers in control." Square tied this to its broader aim of giving sellers time back and called agents a big leap in its ability to do that. It also named trust as the hardest part of the work and said that Claude helps it meet a high standard.